**Is there a checklist of what must be true before Anthropic grants us Enterprise Frontier Safeguards on Claude Platform on AWS?**

For an eligible organization, two items unlock Enterprise Frontier Safeguards (EFS), which is in beta. Your organization must have accepted the EFS terms, and Anthropic must hold a record that the organization doesn't process protected health information (PHI). Neither one is enough alone.

The second item has a consequence: once that record exists, HIPAA readiness is ruled out for the organization. One group should not supply the record for its current organization at all. A company with both a Business Associate Agreement (BAA) with Anthropic and Legacy Zero Data Retention (ZDR) uses EFS in a new organization instead.